**Tunnel OAuth configuration: how it works and its trade-off**

Tunnel OAuth configuration is one of two methods for making OAuth sign-in work through an MCP tunnel in Claude Enterprise; the other is split metadata. A connector setting holds the OAuth endpoint URLs, and the two metadata documents stay as they are. Those documents are the authorization server's metadata and the MCP server's `/.well-known/oauth-protected-resource`. The trade-off is that the method needs a new connector, so members who are already connected have to connect again.